A user turn sent to Claude can hold both the developer's instructions and the question typed by an end user, so the question needs a marked place of its own. Anthropic's enterprise chatbot example, featuring the persona AcmeBot, announces it with the line "Here is the user query for you to respond to:" and then encloses it in XML tags. The actual text is inserted through a template placeholder, giving `<user_query>{{USER_QUERY}}</user_query>`.